Overnight, Chen left Claude Code tending a pull request in a background session, one that runs without a terminal. The process crashed around midnight. In the morning the session was up again, but nothing had been checked since the crash.

He had used a self-paced loop, which is `/loop` with a prompt and no interval, so Claude chooses when to wake up next:

```text
/loop check the PR for new review comments
```

In a background session, a self-paced loop stops if its next wakeup comes due while the session's process isn't running, as after a crash. Once the process starts again, the transcript shows a notice that the wakeup won't fire.

To continue, Chen replies to the session and asks Claude to keep the loop running.